When Anthropic has verified the identity of a plugin's developer, the Claude marketplace describes that plugin's developer tier as Verified. One listing showing this tier is a plugin for drawing Sankey diagrams, which display where amounts come from and where they go. That plugin is made by Pagespool, and its name is Sankey Diagram Maker.